**Worked Example: Two People Ask About Enterprise Frontier Safeguards**

Priya and Tomás both come across Anthropic's page for Enterprise Frontier Safeguards (EFS) on claude.com. They read that EFS brings together zero data retention (ZDR) and safeguards for detecting misuse, and that Anthropic calls those safeguards "state-of-the-art." Each wants to follow up, but their situations differ.

Priya is responding on behalf of her company. The page tells her, "Companies can now apply using the form in the Verification Portal." She goes to the Verification Portal, since that is the place where a company's application for EFS belongs.

Tomás is looking into EFS as an individual. For him the relevant line is the next one: "Individuals can register their interest below." He fills in the form on the claude.com EFS page itself, and what he has submitted is a registration of interest.

Afterward, Tomás mentions the submission to his manager, who asks whether their organization now has EFS. He answers that it cannot be assumed, and points to Anthropic's warning: "Completing this form does not guarantee your organization access to the controls."

Priya's colleagues have further questions about how EFS combines ZDR with misuse detection. She does not guess at the answers. Anthropic asks customers who want more information to reach out to their account team, so she sends the questions there.